Keeping an idle session's files for twelve hours, or for thirty days, is a setting in self-hosted Claude Managed Agents on Docker Compose. In `.env`, give the value `12h` or `30d` to the variable that governs volume retention for idle sessions:

```bash
CMA_SANDBOX_WORKSPACE_KEEP=12h
```

How long the sandbox stays running after a turn is a separate matter, 1 minute unless you change it. That duration is set with `CMA_SANDBOX_MAX_IDLE` in the same file.